**Case study: proposing a model switch on a seat-based Claude Enterprise plan**

An engineer is asked whether moving a document-review agent to a different Claude model would lower its cost per completed task. Her company is on a seat-based Claude Enterprise plan.

She starts by fetching two Anthropic pages together. Pricing gives her each model's rates and multipliers as they stand now. Cost Optimization gives her the current measured expectations and the recommended starting model. She recalls roughly what both models used to cost, and writes none of it down, because recollected rates and figures are unreliable for every model.

A colleague suggests computing rates from the Usage and Cost Analytics API instead. That route is the fallback for a failed Pricing fetch, and it is limited for this company: on seat-based Claude Enterprise plans, `/v1/organizations/analytics/cost` and `/v1/organizations/analytics/usage` each reflect only usage credits, so a per-token rate might not be obtainable from them. Had Pricing been unreachable and the division unworkable, she would have asked the account owner for rates.

To size the agent's prompts she runs them through `count_tokens`, which returns a count with no inference performed.

One more lookup precedes her proposed diff. Switching models interacts with the preserved thinking check, as does any cost change that edits conversation history, `system` or `tools`. She opens Anthropic's Preserved thinking page to learn which models run that check and what a failure does on each one. Because model choice trades cost against capability, she also marks the switch as needing an eval before it is applied.